Claude Code's self-hosted Agent Proxy reads its settings from environment variables when it starts. Changing a setting therefore takes two steps: edit the variable, then restart the proxy. Keep the downtime short, because runners connect through the proxy. If it stays down for longer than a runner's lease, that runner can exit and interrupt the sessions it is running.